**"Current method" and "Old patterns" headings in Agent Skills**

"Current method" and "Old patterns" are a pair of headings for handling deprecated approaches in an Agent Skill on Claude Platform. The first holds the approach to use now. The second holds legacy material, which can be folded into a `<details>` block:

```markdown
## Current method

Use the v2 API endpoint: `api.example.com/v2/messages`

## Old patterns

<details>
<summary>Legacy v1 API (deprecated 2025-08)</summary>

The v1 API used: `api.example.com/v1/messages`

This endpoint is no longer supported.
</details>
```

With this layout, the Skill supplies historical context while its main content stays uncluttered.